Displaying Claude's text while the beta streaming tool runner of the Anthropic Go SDK handles tool calls needs no filtering by event type. One field carries text on text delta events (the ones delivering a piece of text) and is empty on all others, so printing it unconditionally adds nothing for other events. That field is `event.Delta.Text`.

```go
// runner comes from client.Beta.Messages.NewToolRunnerStreaming;
// events comes from ranging over runner.AllStreaming(ctx).
for event, err := range events {
    if err != nil { log.Fatal(err) }
    fmt.Print(event.Delta.Text)
}
```